While debugging a connection between an AI application and his company's ticketing server, a support engineer prints all the traffic. Some messages are followed by an answer and others are not. He starts flagging every unanswered message as a failure, and his list of suspected bugs grows quickly.

The traffic is easier to read once he knows that Model Context Protocol (MCP) messages fall into two main categories. Request-result messages come in pairs: one side sends a request and expects a result back, as with Call Tool Request and Call Tool Result. Notification messages are one-way: they inform the other side about an event and require no response, as with a Progress Notification. He should first sort each logged message into one of these two categories, then look for missing replies only among the requests.